The header `interleaved-thinking-2025-05-14` is a beta opt-in on the Claude API for manual extended thinking, the legacy mode configured as `thinking: {"type": "enabled", "budget_tokens": N}`. With the header present, the model can think between tool calls. It works on four models: Claude Opus 4.5 (deprecated on Anthropic-operated platforms), Claude Sonnet 4.5 (retired, except on Amazon Bedrock `bedrock-runtime`), Claude Haiku 4.5 and Claude Sonnet 4.6. On Claude Sonnet 4.6 the header itself is deprecated. Adaptive thinking interleaves automatically and needs no header.